While assessing a feature, a product attorney learns that it collects new data and relies on an AI supplier the company hasn't used before. She wants to know which other reviews to start.

The `feature-risk-assessment` skill in the Product Counsel plugin (`product-legal`) of Anthropic's `claude-for-legal` repository defines a handoff for each. If the feature involves new data collection or processing, it calls for the PIA, the privacy-side document:

```
/privacy-legal:pia-generation [feature]
```

The risk section of the feature risk assessment will likely overlap with the PIA's. The skill flags that overlap so work isn't duplicated, but both documents need to exist.

If the feature uses a new AI vendor, the handoff goes to AI governance vendor review, unless that was already done during the launch review:

```
/ai-governance-legal:vendor-ai-review [vendor agreement]
```